**Who actually puts the memory files in my sandbox, and with which credential? Do I write download and cleanup code?**

You write neither. With a self-hosted Claude Managed Agents environment, `EnvironmentWorker`, the worker in the Python, TypeScript and Go SDKs, manages each memory store directory from start to finish. After it claims a work item whose session has stores attached, it creates each store's directory under `/mnt/memory/` and downloads the contents, authenticating with the work item's per-session `secret`. At session end it removes the directory.

Two cautions apply. An existing file or folder at a store's path makes the worker refuse the work item, and a killed worker never reaches the removal step. The `ant` CLI worker and the C#, Java, PHP, Ruby and Rust SDKs don't mount stores at all.